Support manager Gabriel types one sentence to Claude: "Write this week's report from our issue tracker." He has customized Claude beforehand and wants to understand which piece does what, so he knows which one to adjust when the result is off.

The flow is the same whether he asks in chat, Cowork, or Claude Code. The request goes to Claude. A skill, meaning written instructions with his steps, format, or checklist, is read by Claude when the request needs it, and here it supplies the report format. Claude also calls a connector, a connection to the service's MCP server, which reads and acts in the service he uses, in this case the tracker.

A plugin is an optional wrapper that packages both the skill and the connector. Gabriel could install them together as one plugin or add each separately.